After bumping a dependency, Adaeze finds that the part of her Rust tutoring app that explains why Claude declined a question needs another look. Her code reads the refusal information straight off the response and assumes that it always has one shape.

The cause is version 0.5.0 of the Anthropic SDK for Rust, released on 2026-12-22. In that version, `stop_details` in the beta types became a union, meaning a value that can be one of several types. A refusal is only one of the possibilities. The same release added `schema_enforcement_failed` to the beta `stop_details` types.

Adaeze's fix is to check the type of `stop_details` first and read a refusal's fields only once she knows that the value is a refusal. The change was made in the beta types, so the calls to review are the ones in her app that use those types.